Data access comes before any screens in the frontend of the Canopy project management app. A typed fetch wrapper built on the endpoints in `@canopy/shared` is wrapped by React Query hooks, among them `useProjects`, `useIssues` and `useSprints`. Only then does the coding agent add routes, layout, project and issue CRUD, a drag-and-drop board and backlog, sprint planning, epic management, search through MiniSearch, a parser for JQL-like filters, burndown and velocity reports, and the dashboard, with a commit per major feature group. That sequence is Phase 3 of the Canopy build plan in Anthropic's archived re:Invent 2025 demo repository.